**An inconclusive scan counts against the version**

When a content scan completes with the assessment `unknown`, Claude Enterprise handles the plugin version exactly as it handles `fail`. With scanning on, members cannot get the plugin while that version is served, and nothing older fills in. A version still `processing`, or `errored` for a `reason` other than `scan_unavailable`, is withheld the same way. A Plugins API request to serve such a version tells the cases apart by error: the in-progress scan yields `409 scan_pending`, and the other three yield `400 scan_failed`.